**Comparing a sentence with stored vectors**

An internal-tools developer, Aisha, has loaded her company's yearly report into a searchable store as numerical vectors. A manager types a question in plain English, and Aisha cannot see how to match a sentence against lists of numbers.

Step 4 of the RAG (Retrieval-Augmented Generation) flow in the Claude Academy course "Claude with Amazon Bedrock" closes that gap. It converts the user's question into the same embedding format as the stored chunks, where an embedding is a vector representation of text. The Python code calls `generate_embedding`, the same function that the course uses on the document chunks:

```python
user_embedding = generate_embedding("What did the software engineering dept do last year?")
```

The resulting `user_embedding` can be compared against the stored embeddings. Step 5 performs that comparison by searching the vector store for the most similar content.